**Handoff memo: taking over ownership of our Claude connector sign-up**

To Renée,

You're inheriting our work on sign-up from our connector. The feature gives people who add our connector in Claude a dialog box with a **Continue with Claude** option. Here is what to know before touching it.

**Terms.** Signing in with Claude is a Beta Service. It's prerelease software under our agreement with Anthropic, such as the Commercial Terms of Service, plus the Service Specific Terms. Anthropic can change endpoints, parameters and behavior while the beta runs, and the service might not be suitable for production use.

**Which app.** We have a test app and the OAuth app that our live server uses. Connector testing and review concern the live server's app. The dialog box is off for our listing until we ask Anthropic to turn it on.

**Your access.** Finding the connector in the Claude Console and requesting its review takes one Claude account holding two roles. You need Admin in the Console organization. In the claude.ai organization that owns the listing, you need a role that manages it, which on a Team or Enterprise plan should be Owner or Primary owner. Don't ask for claude.ai Admin, because that role can't manage listings. A custom role might not work either.

**After submitting.** Watch the **Sign-up with Claude** column in the connector's row. If it reads **Test link only** after a submission, leave it alone: approved connectors show that status until Anthropic switches the dialog box on. Ask Anthropic support whether we were approved rather than submitting a second time.

**Switching it off.** If the live dialog box has to come down, contact Anthropic support, and allow about 2 hours for the change to take effect.